A homework helper lets students paste any link. Most are short articles, but occasionally someone submits an enormous reference page and token usage for that conversation jumps. The developer has started blocking suspicious links by hand, although an address says little about the size behind it.

The web fetch tool, which lets Claude retrieve full webpages and PDF documents, has a parameter for this: `max_content_tokens`. It protects against inadvertently fetching large content that would consume excessive tokens. In the Messages API it goes on the `web_fetch` tool definition in `tools`:

```json
{
  "type": "web_fetch_20250910",
  "name": "web_fetch",
  "max_content_tokens": 10000
}
```

The value 10000 is only an illustration, and the limit should fit the use case and budget. For scale, an average 10 kB webpage uses about 2,500 tokens and a large 100 kB documentation page about 25,000. In Managed Agents, the setting goes on the agent toolset's `web_fetch` entry.